Kenji, a freelance game developer, wants his Claude Code mod to ask a follow-up question about the current session, but he hesitates. His conversations grow very long, and resending all of that text for one question sounds wasteful.

The mods API method `$.model.fork({ prompt })` suits this case. It sends the current conversation with the mod's prompt at the end, and it does so by repeating the conversation's last request. Because the request repeats what was just sent, the Claude API serves most of it from the prompt cache, which stores the start of a request for reuse.

This benefit has a condition: it holds while the conversation is still cached. A fork that Kenji's mod sends during that period gets most of the conversation from the cache. Once the conversation is no longer cached, he can't count on that.